**What goes in `{tunnel_id}` when rotating a tunnel token?**

*Rotate Tunnel Token, Claude API. What do I put in the URL: the current token, or something else?*

Put the tunnel's ID there. The endpoint `POST /v1/tunnels/{tunnel_id}/rotate_token` has a single path parameter, `tunnel_id`, a string that identifies the tunnel whose connector token should be rotated. Tunnel IDs have the form `tnl_...`.

With the ID stored in a shell variable, the full URL is:

```
https://api.anthropic.com/v1/tunnels/$TUNNEL_ID/rotate_token
```

Send the `anthropic-beta: mcp-tunnels-2026-06-22` header with the request, since the Tunnels API is in research preview and requires it. The API may also change without a deprecation period.